mastodon-content-warning-review is a skill included in Mastodon Posts Skills - Automations.app, a plugin in the Claude marketplace. Per the plugin's listing, it drafts accurate, respectful content warnings for Mastodon. It also distinguishes four things from one another: CW (content warning) text, sensitive-media treatment, local expectations and true confidentiality boundaries.